**I'm scoping the worker for a `self_hosted` environment in Claude Managed Agents and budgeted a week to build a search backend. Is that realistic?**

Cut that item from the plan, because your worker does not run the web tools. A `self_hosted` environment changes who handles the file and bash tools of the prebuilt toolset `agent_toolset_20260401`: your worker has to supply them and run them, where a `cloud` environment would have Anthropic run them on the session's container. `web_search` and `web_fetch` do not move. Both execute on Anthropic's servers in either environment type. Spend the week on the file and shell side of the worker. If the agent should have no web access, disable the two web tools in the toolset's `configs`, since self-hosting does not take them away.